Logged in to the second of two machines serving a seafood wholesaler's order tools, a developer holds a fresh installation credential and is about to use it right there.

That is the wrong machine. For a Claude Enterprise MCP tunnel on Docker Compose, setup runs only on the first host. On an added host, it can add a second certificate authority (CA) to the tunnel and replace that host's certificate.

From the first host's deployment directory, the developer runs this and pastes the setup token at the prompt:

```bash
(
  printf 'Setup token: '; read -rs API_TOKEN; echo
  export API_TOKEN
  docker compose run --rm -T -e API_TOKEN setup </dev/null
)
```

The log ends with `init completed successfully`. The `data/` directory stays in place throughout, as setup keeps a CA that it finds there. For a research preview tunnel, release 3.0.0 or later is required.